**Q: Can the browser tool in the Claude Messages API keep a key pressed for a full minute? I figured the duration was open-ended.**

No, one `hold_key` call is capped at 30 seconds. The browser toolset's `hold_key` action takes a `BrowserHoldKeyInput` object, whose `duration` field is a number of seconds with a minimum of 0 and a maximum of 30. A value of 60 is out of range. The object has two more fields: `text`, a string naming the key or chord to hold, and an optional `tab_id` for the tab to act on. The longest allowed hold looks like this:

```json
{
  "duration": 30,
  "text": "BackSpace"
}
```